**A raw model that won't follow directions**

A hobbyist building a recipe-scaling tool tries a raw text model that has only learned to predict the next word. He types "Double this recipe," and the output wanders. Only elaborate prompt tricks get anything usable.

This is typical of models that have had pretraining alone, the initial training on a large unlabeled corpus. They are not inherently good at answering questions or following instructions, and drawing out the behavior you want often takes deep skill in prompt engineering.

Two further steps refine such models for a wide range of tasks. Fine-tuning adds training on additional data, and RLHF (reinforcement learning from human feedback) trains toward human preferences. Claude is based on a large language model that went through both, so moving the tool to the Claude API means starting from a refined assistant.